Left alone, the Python SDK's tool runner for the Claude API (beta) appends each turn's original tool result to the conversation automatically. When you want your modified version to go to Claude in its place, the runner has to be handed that version together with the assistant message that requested the tool. Fetch the result with `runner.generate_tool_call_response()`, change it, and finish with the call that suppresses the automatic append, `append_messages`:

```python
tool_response = runner.generate_tool_call_response()
# ... change blocks in tool_response["content"] ...
runner.append_messages(message, tool_response)
```